A landscape designer launching a planting-plan service has no customers yet, so she has no past cases with known answers to test an agent against. Anthropic's launch-your-agent skill, which builds on Claude Managed Agents, adapts its testing to what a founder has.

With no real data, as in her case, it synthesizes 2–3 plausible test inputs with the founder during the interview and flags in NEXT-DIRECTIONS, its plan of later versions, that the first week of real usage is the eval. With one known-good artifact, it derives the grading rubric from that artifact. With real inputs but no right answers, the founder marks each rubric criterion pass/fail by hand on run #1, which sharpens the rubric for run #2.

Sensitive real data is used only if the founder is comfortable, as there is no ZDR and session data is stored. Otherwise it is hand-redacted or replaced with synthesized look-alikes.